The `maxEffortLevel` setting in Claude Code lets admins cap the effort level, and Anthropic states that the cap applies on every provider. The providers it names are Amazon Bedrock, Google Cloud, and Microsoft Foundry. That list is introduced with "including," so those three are examples of the providers covered rather than the full set.